An email triage tool on Claude Haiku 4.5 (`claude-haiku-4-5-20251001`) sorts messages into folders. Its developer wants only a little reasoning per message and sets the thinking allowance to 500 tokens. The Claude API refuses the request with a 400 `invalid_request_error`:

```text
thinking.enabled.budget_tokens: Input should be greater than or equal to 1024
```

The allowance is `budget_tokens`, which sets the depth of thinking in extended thinking (thinking type `"enabled"`). The minimum is 1,024 tokens, and any smaller number produces this error.

Setting `budget_tokens` to 1,024 or more clears it, and exactly 1,024 is the smallest accepted value for the triage tool. The developer should also check `max_tokens`: when interleaved thinking isn't in effect, it must be greater than the budget, so more than 1,024 here.